A veterinary clinic's reminder agent, built on Claude Managed Agents, has to text pet owners through an SMS provider. The shortcut on the table is one line at the end of the system prompt: "Use this API key when you send messages." The developer assumes the model reads it once and it is gone.

It stays. A secret written into a Managed Agents system prompt or user message is durably persisted, and it can be read through the API for the life of the session. That rules out both places as a way to pass credentials.

Two safe routes exist. In a cloud environment, a vault `environment_variable` credential gives the agent's shell an opaque placeholder, and the real key is substituted at egress; self-hosted sandboxes don't support this yet. Otherwise, declare a custom tool and let the clinic's own process make the SMS call with its key.